**Q: Our users have no Claude accounts, and Claude Desktop reaches the model provider with an API key. Whose account does Auto-connect use for a managed MCP server?**

It uses the Windows account, without comparing names. Claude Desktop doesn't know who the user is when two conditions hold: users sign in neither with a Claude account nor to a bootstrap server, and the organization uses an API key, a credential helper, AWS sign-in, an AWS profile, gcloud sign-in, or a Google credentials file for the model provider. **Auto-connect** (`oauth.autoConnect`, version 20.10192.0 or later) then skips its usual match on user name or email address. Shared logins are the exception: if several people have used Claude Desktop under that Windows account, the app doesn't try the sign-in.